With one afternoon to prototype a crossword-clue generator, a solo developer wants to try both ways of reaching Claude through a Google Cloud project. Her to-do list needs a first item for each.

The two offerings start in different places. Claude Models on Google Cloud (Anthropic managed), where Anthropic operates the Claude API, begins with setting up an account. It involves a new Anthropic organization for her project. Claude Models on Google Cloud (Google managed), where Google operates Claude models as part of Agent Platform, begins with installing an SDK. It has no Anthropic organization, and the service to enable on the project is the Agent Platform API, `aiplatform.googleapis.com`.

Each path then leads to a first request. Both offerings use the Anthropic SDK for her language and Google Cloud credentials, but she grants access to each one separately, through its own IAM roles.